Claude Models on Google Cloud (Anthropic managed), Claude Platform on AWS and the Claude API form the group of three platforms where thinking is available through both the Messages API and Managed Agents. Thinking is Claude's reasoning through a problem ahead of its answer. Each of the three lists all models for both APIs. The two APIs treat the feature differently: the Messages API has it on by default, and Managed Agents has it always on with no `thinking` field in the agent definition.